# Normalizing timesheets in the payroll-prep skill

Anthropic's Small Business plugin, published in the GitHub repository anthropics/knowledge-work-plugins, includes a skill called payroll-prep. The skill accepts hours from Gusto, from QuickBooks Payroll, or from an uploaded spreadsheet. Its timesheet intake reference then tells Claude to normalize those hours, which means converting them into one fixed layout.

## The target layout

The unit is one row per person per day, with ten columns:

```
person | date | in | out | break_min | regular | ot | pto | holiday | job
```

The first two columns identify the worker and the day. `in` and `out` hold the clock times, and `break_min` holds break minutes. Four columns sort hours by type: `regular`, `ot` (overtime), `pto` (paid time off) and `holiday`. The last column, `job`, records the job.

## Which date an overnight shift gets

Since every row carries a single `date`, a shift that runs past midnight needs a rule. The skill assigns it to the day on which it started. A shift that begins on Tuesday night and ends on Wednesday morning is therefore a Tuesday row. This is a default: if the business owner's policy says otherwise, the policy decides.

## Whether hours are rounded

Rounding also depends on the owner. When the owner has stated a rounding policy, Claude is to follow it. When no policy exists, the instruction is "do not round at all."

The two rules have the same structure. In each, the owner's policy comes first, and the skill supplies a fixed fallback for a business without one: the start day for overnight shifts, and unrounded hours for rounding.